**Reading the rest of a Claude Code timeout error**

The text after `Request timed out` can contain the fix. Where Claude Code extends the message and mentions an environment variable, follow the instruction it gives for that variable. The extra wording can also identify which limit was responsible: a request that was cut off by the body idle timeout, the limit on time spent without a response, is reported with the words `No data arrived`.